**Merge logic in Retriever.search()**

The merge logic in `Retriever.search()`, from the Python multi-index RAG (retrieval-augmented generation) pipeline in the Claude Academy course on Claude with Google Cloud's Vertex AI, runs after results are collected from every index. It builds `doc_ranks` to track document ranks across all search results, defines `calc_rrf_score` to calculate Reciprocal Rank Fusion (RRF) scores, keeps documents scoring above 0, and returns the top-k documents sorted by combined score. It takes the place of the final comment below.

```python
def search(self, query_text, k=1, k_rrf=60):
    all_results = [index.search(query_text, k) for index in self._indexes]
    # ... merge logic here ...
```